**Q: Is it fine to paste an MCP tunnel token into our team wiki next to the tunnel ID? And does Anthropic issue the CA cert for the manual setup?**

No to both. The tunnel token must be treated as a secret, so hand it to your tunnel stack as a secret. You reveal it in the Claude Console with the eye icon next to **Token** on the tunnel's detail page. The CA certificate comes from you: when you deploy without programmatic access, you generate it and register it on the tunnel yourself. Those two items are the extra inputs for a manual deployment, on top of the tunnel ID and tunnel domain that every deployment needs. MCP tunnels on Claude Platform are in research preview.